**Q: The Anthropic Sandbox Runtime (srt) installer on Windows got past the UAC prompt and has now been busy for minutes. What is it doing, and can I opt out?**

After its elevated step, `windows-install` makes your user profile readable to sandboxed commands, except for credential stores. It does this as the user who ran the install, without elevation, and on a large profile it takes minutes the first time. Beforehand it prints one line announcing this and naming the configuration files that can hold feed tokens.

You can skip the grant with `--skip-profile-grant`, or undo it later:

```powershell
srt-win profile forget
```

The sandbox works without the grant, but its commands then read nothing in your profile. On a computer that several people use, read the README's "Shared machines" part before installing.